**Q: How do I make one Claude Approvals rule ask for less in certain cases? If two cases match, which wins?**

Add an `override` list to the rule in `.claude/approvals.yml`. An entry changes the rule's verdict while its own `if`, which is required, is true. Approvals reads from the top, and the first true override applies.

```yaml
    verdict: { claude: comments, seats: 2 }
    override:
      - { if: "claude/code_review = pass", verdict: { claude: approves, seats: 1 } }
```

Each entry needs at least one of `verdict`, `reuse`, or `findings`. In `verdict`, each field you write replaces the rule's, and `seats` is replaced as a whole. `reuse` and `findings` replace the rule's whole value. `purpose` and `use` are optional, and here `use` can copy `verdict` and `findings`.